# Worked example: a weekly report with `/status-report`

Suppose an operations lead needs a weekly update on a team called Facilities. The team, names and figures here are hypothetical, while the command and layout come from the status-report skill in Anthropic's Operations plugin.

**The request.** The command accepts `[weekly | monthly | quarterly] [project or team]`, a period followed by a subject:

```
/status-report weekly Facilities
```

**The top of the report.** The skill's Markdown template starts with a title naming the project or team and the period, then the author and date. The Executive Summary and Overall Status follow immediately. The skill advises leading with the headline on the grounds that busy leaders read the first 3 lines, so the main news about Facilities belongs here.

**The metrics.** Key Metrics comes third. Each KPI gets a target, an actual value, a trend (up, down or flat) and a green, yellow or red status:

```markdown
### Key Metrics
| Metric | Target | Actual | Trend | Status |
|---|---|---|---|---|
| Requests closed | 50 | 44 | up | 🟡 |
```

**The work.** Accomplishments This Period lists the wins. After it, the In Progress table records each item with owner, status, ETA and notes:

```markdown
### In Progress
| Item | Owner | Status | ETA | Notes |
|---|---|---|---|---|
| Desk relocation | Dana | Underway | Friday | Second floor remains |
```

**The close.** Three sections finish the report in a fixed sequence: Risks and Issues, then Decisions Needed, then Next Period Priorities, which the template shows as a numbered list.